# Design note: client, conversation and request settings in a Ruby chat service

In a chat service built on the Anthropic Ruby SDK, Claude settings have different lifetimes, and the code is easier to get right when each one is created at the matching level.

**Client level.** Some providers have no server-side support for refusal fallbacks, the mechanism that retries a refused request on another model. There the SDK can retry on its own. The client is constructed with `middleware: [Anthropic::BetaRefusalFallbackMiddleware.new([{model: ...}])]`, where the model is identified by that provider's ID, and requests carry no `fallbacks` parameter.

**Conversation level.** The middleware is paired with `Anthropic::BetaFallbackState`. A new conversation gets a new instance, and that same object accompanies each `client.beta.messages` call of the conversation as `request_options: {fallback_state: state}`. Storing it beside the message history keeps conversations from sharing one.

```ruby
class Conversation
  attr_reader :messages, :fallback_state

  def initialize
    @messages = []
    @fallback_state = Anthropic::BetaFallbackState.new
  end
end
```

**Request level.** A task budget, which states a total number of tokens for a task, travels with the request. It is in beta, so the call is `client.beta.messages.create` with `betas: ["task-budgets-2026-03-13"]`. On Claude Opus 5.6 (`model: :"claude-opus-5-6"`), a 64,000-token budget is written `output_config: { task_budget: { type: :tokens, total: 64_000 } }`, alongside `max_tokens`, `tools` and `messages`.

Failures are handled per request as well. Wrapping the call in `rescue Anthropic::Errors::APIStatusError => e` gives access to `e.type`, which lets the service tell a `:rate_limit_error` from an `:overloaded_error`.